Split-endpoint OAuth in MCP Tunnels (private beta) lets Claude use an auth server behind an IP allowlist and takes three steps. First, add an MCP Gateway route such as `auth: http://your-auth-server:8080`. Second, have `/.well-known/oauth-authorization-server` return the metadata below, where only `authorization_endpoint` uses the existing hostname.

```json
{
  "issuer": "https://auth.<tunnel-id>.tunnel.anthropic.com",
  "authorization_endpoint": "https://<your-allowlisted-host>/authorize",
  "token_endpoint": "https://auth.<tunnel-id>.tunnel.anthropic.com/token",
  "registration_endpoint": "https://auth.<tunnel-id>.tunnel.anthropic.com/register",
  "code_challenge_methods_supported": ["S256"]
}
```

Third, point the MCP server's `/.well-known/oauth-protected-resource` at the tunnel issuer.